When mix needs to be separated from price and volume, a variance can be split into three effects instead of two. Mix Effect is Budget Price x Budget Volume x (Actual Mix - Budget Mix). Volume Effect is (Actual Volume - Budget Volume) x Budget Price x Budget Mix. Price Effect is (Actual Price - Budget Price) x Budget Volume x Actual Mix. Anthropic's finance plugin gives these formulas in its variance-analysis skill, under the name three-way decomposition.